**Giving Claude information about a document that stays out of the citations**

Sometimes a developer wants Claude to know something about a document without that note turning up as quoted evidence. With citations in the Claude API, text inside the document's `source` can be cited, so a note placed there could be quoted back. The place for such a note is the optional `context` string, which influences the answer yet is unavailable for citation. It is a sibling of `type`, `source`, `title` and `citations`, not a key nested within `source`, as this Python line shows for an existing document block dictionary:

```python
document["context"] = "Content may be out of date."
```